`GET /credentials/{credential_id}` fetches a single credential from a Claude Tag Bundle, while `GET /credentials` fetches the Bundle's credentials as a paginated list. Both paths are appended to `https://api.anthropic.com/v1/organizations/claude_tag/bundles/{bundle_id}`. Neither response exposes secrets, because a returned credential's `auth` object omits every secret field. The two requests belong to the Claude Tag API, which is in beta and restricted to Claude Enterprise organizations.